**Q: When Claude Code proposes a plan that's close but not quite right, is rejecting it just a flat "no"? I'd like to explain what's wrong.**

You can explain. Claude Code 2.0.57, released December 3, 2025, added a feedback input that appears when you reject a plan. It lets you tell Claude what to change, so the rejection carries your correction with it. For example, you could reject a plan and write that the tests should be updated before the refactoring starts.

The feedback input arrived in 2.0.57, and running `claude --version` shows whether your installation is that version or newer.